**The AI produced a tidy values document from my notes. That means I'm finished with the drafting part, right?**

One step remains. In Lesson 8 of Claude Academy's AI Fluency for K-12 Educators course, the AI's draft of your personal AI value document is followed by a step called "Make it yours." Read the draft carefully. Fix whatever doesn't sound like you, add what is missing, and cut anything that isn't true. The course says personal AI values only work when they reflect how you actually work, so a sentence that reads well but doesn't describe your practice should come out. After this edit, the exercise moves to Part II, where you commit to keeping the document alive.